# Worked example: a Claude apps gateway on Microsoft Entra ID

A platform team wants its developers to sign in from Claude Code to a Claude apps gateway using Microsoft Entra ID as the identity provider (IdP), and to receive managed policies according to group.

**Registration.** In Entra, the team creates a confidential OAuth/OpenID Connect (OIDC) web application. It enters one redirect URI and no others, `https://<gateway>/oauth/callback`, substituting its gateway's hostname, and assigns the application to the engineering groups that should have access.

**Credential.** The team now decides how the gateway will authenticate to the IdP. The registration's client secret serves this purpose. For an IdP that uses certificate credentials instead, the gateway authenticates with a certificate uploaded to the registration. This team takes the client secret.

**Issuer.** In `gateway.yaml`, the issuer carries the tenant ID. As a key path:

```text
oidc.issuer: https://login.microsoftonline.com/<tenant-id>/v2.0
```

**Group matching, first attempt.** The team adds a groups claim to the app registration and writes the name "Backend Engineers" into `managed.policies.match.groups`. That is the wrong value for this tenant. Entra's default is to emit group Object IDs, and when it does, `managed.policies.match.groups` should hold those IDs. Swapping the name for the group's Object ID corrects the entry.

**Group matching, second attempt.** Reviewers find a policy list full of Object IDs hard to follow, so the team moves to App Roles, the route to human-readable names. It defines the roles in Entra, assigns them to developers, and tells the gateway to read them:

```text
oidc.groups_claim: roles
```

Both routes are valid. A groups claim with Entra's default output means matching on Object IDs, while App Roles require defining and assigning the roles first.